Leadership at a solar installer wants a pie chart: how many teams still group separate conversations in the older style of Claude project, and how many have moved to the style where Claude coordinates the work. The developer goes looking for two endpoints to query.

One is enough. For a Claude Enterprise organization, List projects in the Claude Compliance API returns classic projects and projects in the new projects experience in the same list, with the same fields. The boolean `is_coordinated` tells them apart:

- `false` marks a classic project, which bundles chats.
- `true` marks a project in the new projects experience, one ongoing conversation with a thread for each task.

The chart needs a single paginated walk of the list, using a Compliance Access Key with `read:compliance_user_data`, and a tally of the two values.